**Q: I'm new to this. If I add the beehiiv connector to Claude, is there anything in it for my community, my podcast or my audience segments?**

All three areas have tools in the beehiiv connector, which connects a beehiiv workspace to Claude. For community there are `ban_community_member` and `create_community_invite`. The podcast tools include `delete_podcast_episode` and `delete_podcast_show`, one named for a single episode and one for a show. Segments appear in `add_segment_to_newsletter_list`. As the verbs show, these five names describe changes to the workspace: banning, creating, deleting and adding. Podcasts and segments are both named in the connector's Claude marketplace listing as parts of the beehiiv ecosystem that Claude has access to.